An engineer reading a trace for a PHP job, say one that summarizes issues, may want the Claude API work to sit underneath the job's own OpenTelemetry span. With the Anthropic PHP SDK, placement of the call achieves this: start and activate a span in the application, then call the SDK while that span is active. The application's span then contains the span for the SDK call, and that SDK span in turn contains the API span, giving a three-level hierarchy.